During a refactor, Kwame wants his tests run twice an hour on his own machine. The scheduling form in Claude Code Desktop refuses him, because it rejects anything more frequent than once per hour.

He can skip the form and ask Claude in a local Desktop session to set the schedule of the local scheduled task. Claude isn't held to the once-per-hour limit, so Kwame types:

```
run the test suite every 30 minutes
```

Claude can also set a single run at a future time, which the repeating presets don't cover. Before the weekend, Kwame asks:

```
next Monday at 9am, summarize the pull requests merged since Friday.
```

Both tasks run on his computer, so they fire only while the desktop app is open and the machine is awake. Local scheduled tasks require Claude Desktop 1.1.5368 or later.